**Is the Anthropic SDK required for connected traces?**

*My understanding was that only the Anthropic PHP SDK can tie Claude API spans to an application trace. Our PHP code uses a different HTTP client, and we'd rather not migrate just for that.*

No migration is needed. When you call the Claude API from PHP without the SDK, over raw HTTP or through another client, inject the active span's trace context into the request headers yourself:

```php
use OpenTelemetry\API\Trace\Propagation\TraceContextPropagator;

TraceContextPropagator::getInstance()->inject($headers);
```

`$headers` holds the headers of your outgoing Claude API request. Trace context is the information that identifies your current OpenTelemetry trace and span. It is taken from the active span, so run the injection while your application span is active, then send the request with those headers to connect the API spans to your trace.